A logistics company has just acquired a smaller freight broker with its own Claude organization. Employees who work for both now see "Restricted by your admin" beside the broker's organization in the Claude Desktop account menu. Tomasz, the administrator, wants to let that one organization in and keep personal accounts out.

The **Allowed organizations** list in the Enterprise Admin Console does this. It names the organizations that remain usable while the **Block other accounts after a member signs in** switch is on. Tomasz follows these steps:

1. Open **Organization settings > Desktop 3P > Connection** and find **Desktop sign-in**.
2. Click **Edit list** in the **Allowed organizations** row.
3. Add the broker's organization ID on its own line, below his own organization's ID.
4. Click **Save**.

Order matters when the block is currently off: the list should be saved before the block is turned on.